**Case study: three teams, three places to review Claude eval inputs**

Each of these teams used the `/claude-api build-eval` workflow to build an eval for a Claude-powered app. Each needed the app's owner to read the input cases before approving them.

*The notebook team.* The owner of a summarizer reads every transcript in a notebook. The cases went into that notebook. A tool that the reviewer already uses for prompts and transcripts takes priority over the workflow's own formats, since the goal is that the inputs get read.

*The team with no habit.* A scheduling assistant's owner had no viewer or convention, so the default applied: a markdown file. It began with a table of `id`, `tags`, `expected` and attached file path, followed by a section for each case.

*The team that wanted a web page.* A support bot's cases came from tickets and were already in the eval's results row shape. A developer offered to write a quick HTML page around them. That idea was dropped, because ticket text is untrusted, and a `<script>` typed into a ticket would run in the owner's browser once interpolated into hand-written HTML. The team ran the workflow's report builder and handed over `report.html`. The builder escapes, sanitizes and sandboxes case text, and it is the one HTML surface meant for this content.

On the third team, one ticket also needed the owner's classification. The first draft asked, "Is case 17 billing or account?" The version that was sent carried the text itself: "The customer wrote 'I was charged after closing my profile.' Billing or account?" The owner could answer without opening the report to hunt for a row.